**Q: I'm new to this. How do I begin using Claude with my bank accounts, and where are the instructions?**

Look for Personal Finance in Claude's sidebar. When it appears there, open it, connect one account, and ask a single question. Anthropic suggests starters such as "Can I afford a trip this spring?" or "How much could I save each month?"

The Help Center has the setup steps, and it also explains how your data is used and kept. More details on privacy are in the Privacy Center. Anthropic announced Personal Finance in Claude on November 5, 2026, saying that it would start rolling out in beta that week on the Pro, Max, and Ultra plans in the US.